Why would tracing that covered Claude API calls under the `anthropic` Python SDK 0.x show none after the move to 1.x, with no warning? The SDK replaced `httpx` with its maintained fork `httpx2`, and tracing or APM (application performance monitoring) instrumentation that patches `httpx` stops observing those calls. The instrumentation to look for is OpenTelemetry's `opentelemetry.instrumentation.httpx` module with its `HTTPXClientInstrumentor`, and the `HttpxIntegration` from Sentry.